Two colleagues at a small accounting software firm compare experiences. Devon remembers Claude Code losing track of saved notes without any warning, while Priya says she gets a clear error whenever the notes file grows too long. Both are describing the auto memory index, `MEMORY.md`, on different versions.

Claude Code loads only the first 200 lines or 25KB of that index, whichever comes first. Before v2.1.210, an index over the limit was silently truncated on the next load, and nothing signalled the problem at the moment Claude wrote to the file. From v2.1.210 on, a write that leaves the index over a limit still succeeds, but Claude Code returns an error to Claude saying so. Devon's silent loss matches a version earlier than v2.1.210, where the absence of an error was no proof that the index fit.